**The project conversation in a Claude Code project**

The project conversation is one long-running session at the center of a Claude Code project, a feature in public beta on Pro, Max, Ultra, Team, and Enterprise plans. In it Claude acts as the Project coordinator. It takes what you send, decides what becomes a thread (a separate worker session), and keeps track of every thread it started. A project consists of this one conversation plus those threads. The coordinator's view has a limit: it sees what threads report back, not every step they take.